Unexpected choices can come up partway through delegated work, and the requester can influence them ahead of time. Saying who the audience is, how polished the output should be, what should be avoided, and which decisions need to return to a human gives Claude guidance for those moments. For this reason, telling Claude what to prioritize is one of the elements of a request to Claude Tag, alongside the goal, the inputs and a way to check the work.